A support engineer at a game studio gets a ticket from a contract artist who says Claude Code seems set up differently for her than for her teammates. The artist is in none of the studio's ordered groups, so the engineer wants to see exactly what the fallback configuration contains before touching anything.

Anthropic's beta organization API offers a read endpoint for this, named Get RBAC Group Default Claude Code Managed Settings:

```
GET /v1/organizations/claude_code/managed_settings/rbac_group_default
```

The call retrieves the default Claude Code managed settings. These are the settings given, in `rbac_groups` mode, to members who belong to no RBAC Group in `rbac_group_order`. If the studio is in that mode, the retrieved settings are the ones that apply to the artist, since she sits outside every group on that list.